**Create request: the only place for the wait tool on a thread**

The create request opens a message thread on the Claude Messages API (beta). It looks like an ordinary request with full `messages`, `system` and `tools`, plus `"thread": {"type": "create"}`. A conversation that uses async tools must list the wait tool, which belongs to the async tools feature, in this request. The continue requests that follow can't send `tools`, and including the field, even as `null`, is a 400 error.

```python
# Python SDK
reply = client.beta.messages.create(
    model="claude-opus-5-6", max_tokens=16000,
    messages=messages,
    tools=[*my_tools, wait_tool],  # wait_tool: your wait tool declaration
    thread={"type": "create"},
    betas=["message-threads-2026-08-12"],
)
```